# How to promote a custom Agent Skill from development to production

Custom Agent Skills on the Claude API are versioned, and the `version` field in a Messages request's `container` selects the version that runs. The snippets show Python `container` values.

**1. Iterate with `"latest"`.** While the Skill is still changing, let each request pick up the newest upload automatically.

```python
container = {
    "skills": [
        {
            "type": "custom",
            "skill_id": "skill_01AbCdEfGhIjKlMnOpQrStUv",
            "version": "latest",
        }
    ]
}
```

**2. Record the ID of the version you tested.** It appears in the response that created the version, and the List Skill Versions API returns it too. Without the `skills-2025-10-02` beta header, that list arrives newest first as `{ data, next_page }`, and `limit` accepts 1 to 1,000 with a default of 20. With the header, the order is oldest first and the shape is `{ data, has_more, next_page }`. A page cursor from one shape is invalid on the other.

**3. Pin that ID in the deployed request.**

```python
container = {
    "skills": [
        {
            "type": "custom",
            "skill_id": "skill_01AbCdEfGhIjKlMnOpQrStUv",
            "version": "skver_01AbCdEfGhIjKlMnOpQrStUv",
        }
    ]
}
```

With the pin in place, later updates to the Skill leave deployed behavior unchanged.

**4. Look for unpinned references.** A missing `version` acts like `"latest"`. In either case, an upload by anyone in the workspace changes what production agents run, effective immediately.

**5. Quote the ID in configuration.** Version IDs are strings without exception, so JSON or YAML files should wrap them in quotes, including those that look like numbers.